The tasks in `evals/golden.jsonl`, the end-to-end eval of the support-desk example in Anthropic's single-agent-loop-kit, fall into two groups. The first twelve, t01 to t12, cover each domain. The remaining seven, t13 to t19, carry the tag `break-check`, and their job is to notice a change breaking something. Together the two groups make up the file's nineteen tasks.